A training manager at an insurance brokerage, Odile, noticed that the screenshots in her onboarding deck were out of date. New conversations now opened on a different model, although nobody at the company had changed a setting.

This is how Claude Enterprise behaves out of the box. Every new conversation starts on a default model, on every surface (a place where members use Claude) that supports it. Until the organization chooses its own, the default follows Anthropic's default, which updates as models are released and retired.

If Odile wants a stable starting point, the organization can choose an organization default model, which holds through releases until it is changed. One exception remains for her deck: where the organization's chosen model isn't available in a product, that product falls back to Anthropic's recommendation.